**Copy-paste check: which parts of the sandbox chart reinstall commands do I change per environment? Self-hosted Claude Managed Agents, GKE, `v1alpha1` already removed.**

With the default names, the commands are the following, run from the top directory of your server's release archive:

```bash
kubectl -n cma delete sandboxtemplates,sandboxwarmpools --all
kubectl -n cma delete secret -l owner=helm,name=cma
helm install cma kubernetes/chart --namespace cma -f cma-values.yaml --wait
kubectl -n cma rollout restart deployment
```

Swap in four things: the environment's namespace, its Helm release name, its values files, and its `--set` options. The release name appears twice, once after `helm install` and once in the `name=cma` selector. The two delete commands remove Helm's history and the objects that Helm can't update. If the install fails, fix the cause and repeat the commands without running `helm uninstall`.